**My backend already creates a placeholder PIN when I set up a Zoom cobrowse session. I can just show that to the customer, can't I?**

No. With the Zoom Cobrowse SDK, the authoritative PIN for an agent to join is `payload.pincode`, delivered to the customer page by the `pincode_updated` event. The Zoom plugin's Cobrowse get-started guide warns against showing or relying on provisional PIN values from backend or session placeholders.

Register the listener on the `session` object that `ZoomCobrowseSDK.init` returns:

```javascript
session.on("pincode_updated", (payload) => {
  console.log("PIN Code:", payload.pincode);
  // This is the authoritative PIN for agent join
});
```

Display that one value to the customer, who then shares it with the support agent.